Joining an external Zoom meeting as a bot takes an OBF token or a ZAK token, fetched via the REST API. Raw recording can use a Meeting Recording Token, which is optional and comes from the API operation `meetingLocalRecordingJoinToken`. Beneath these case-specific tokens sits the baseline: a JWT token, generated from the Client ID and Secret of a Zoom Meeting SDK App created at marketplace.zoom.us, the Zoom Marketplace. The Zoom plugin's `meeting-sdk/linux` skill (anthropics/knowledge-work-plugins) lists these as the credentials for the Zoom Meeting SDK for Linux.